**Question:** If I add a session-keeping policy at the top of our Claude apps gateway, do users still get the settings from their usual team policy? And how would I keep sessions for everyone?

**Answer:** By default they don't. The gateway applies only the first policy that matches a user and fills anything it omits from the catch-all policy, not from the team policy. So copy into the session-keeping policy whatever other settings those users need. To keep every user's idle Claude Desktop sessions, set `chatSessionRetentionDays`, `coworkSessionRetentionDays` (the earlier name of `taskSessionRetentionDays`, used on the gateway), and `codeSessionRetentionDays` to `3650` in the catch-all policy, leave that policy last, and set them to `3650` in every other policy that sets any of the three.